**Decision guide: questions to ask about Rubrik Code Guardian**

Rubrik Code Guardian is an AI code security service offered through the Claude Marketplace. The answers below follow what its listing there states.

**Where does our code need to be hosted?**
The listing names two platforms, GitHub and Azure DevOps. The service uses Claude to review a secure copy of repositories from either one and to trace, as an attacker would, how weaknesses in the code connect.

**Will a scan change our working repositories?**
The listing says live repositories stay untouched. Its secure scanning feature runs each review from an air-gapped copy, a copy isolated from other systems, rather than from the live code.

**What happens to the scanning environment afterward?**
Reviews take place in an isolated environment, and that environment is removed once the run ends.

**Can results reflect the way our organization works?**
The listing says everything is grounded in the customer's own code, architecture and security context. In addition, a feature named context-aware review allows a team to apply its business and repository context, so that results match how the team builds and ships.

**How do we buy it, and can an existing commitment count?**
The product is available through the Claude Marketplace, where its page offers a "Request to buy" option. An organization that has an existing Anthropic commitment can apply that commitment to the purchase.